**Q: Several of us edit our Claude API federation rules, and I'd love to know who touched one and when. Does the update response tell me anything like that?**

It does. The `FederationRule` object returned by Update Federation Rule (`POST /v1/organizations/federation_rules/{federation_rule_id}`) pairs each lifecycle timestamp with an actor ID:

- `created_at` goes with `created_by_actor_id`.
- `updated_at` goes with `updated_by_actor_id`.
- `archived_at` goes with `archived_by_actor_id`.

In the example response, `created_at` and `updated_at` both read `2024-10-30T23:58:27.427722Z`, and `archived_at` reads `2019-12-27T18:11:19.117Z`. The archive fields appear in that example even though an archived federation rule cannot be updated. Such a request returns 400, and the fix is to create a new rule.